On a quiet afternoon when nobody tagged the agent in Linear, Fatima's server still received a stream of "session finished" notices. She shares an Anthropic workspace with a data team whose scripts run their own agents.

That sharing explains it. An Anthropic workspace webhook fires for every session in the workspace, so each `session.status_idled` event from other agents, scripts or teammates also hits her endpoint. The setup guide for the Linear × Claude Managed Agents quickstart says the handler must filter these out. The steps are to call `sessions.retrieve(id)` with the ID from the payload, check the session for the bridge's own `metadata` keys (`linear_session_id` and `linear_org_id`), and return 204 for anything that isn't the bridge's. With that filter, Fatima's handler discards the data team's sessions and goes on only with those that carry its keys.